**We took an analyst out of a directory group that's mapped to a seat tier in Claude for Government. I assumed she'd lose that tier's models right away. Doesn't she?**

No. Leaving a mapped group doesn't take the seat tier away. She keeps it, along with its models and spend limits, until another group mapping or an owner moves her. The same holds for people whose group's mapping is removed on the Group mappings page. There is one more way she could be moved: if the tier has a seat limit, a reconciliation (the pass that applies directory pushes and mapping changes to your user list) can move her off it. If you want her on a different tier, map one of her groups to it or have an owner move her.